**Why `claude-lock.json` belongs in version control**

`claude-lock.json` is a lockfile that `ant apply` writes when it runs. It came with `ant` CLI version 1.30.0 on September 3, 2026, along with the command itself, which creates and updates Claude Platform resources from repository files. Commit the lockfile so that later runs, whether on your machine or in CI, update the same resources instead of creating new ones.